`cma-server files audit` is a cleanup step for restored self-hosted Claude Managed Agents deployments that use the Files API. It lists the files whose contents are gone after the database restore. For instructions on running it, read the documentation in the new release's archive. A restored deployment that doesn't use the Files API has no need for the command.